**Troubleshooting: tool input from a streamed Claude API response will not parse as JSON**

*Symptom.* A client streams a Claude API response, tries to parse the input of a `tool_use` content block as each event arrives, and gets JSON parsing errors.

*Cause.* The evaluation set of the Claude Cookbook guide "Retrieval augmented generation" (July 2, 2024) describes the behavior: during streaming, a `tool_use` block is delivered as partial JSON strings inside `content_block_delta` events. A single fragment is only a piece of the JSON input.

*Fix.*

1. Identify the kind of delta. Two types exist. A text delta carries a text update in its `text` field, and an input JSON delta carries a JSON input update in its `partial_json` field.
2. Append each `partial_json` string to a buffer and do not parse it yet.
3. Wait for the `content_block_stop` event, then parse the accumulated string. Pydantic and the SDK helpers are both options for the parsing step.

*If a RAG assistant explained this wrongly.* The same guide tests this topic in its end-to-end evaluation, where a Claude judge (Claude 3.5 Sonnet in the recorded run) compares the pipeline's Generated Answer with a reference Correct Answer. The judge's reasoning appears in `<explanation>` tags and its `true` or `false` verdict in `<is_correct>` tags, inside an enclosing `<content>` element. For the streaming question, the explanation checked five points: partial JSON strings, `content_block_delta` events, accumulation by the client, parsing after `content_block_stop`, and Pydantic or SDK helpers. Reading an assistant's answer against those five points shows which step it dropped.